**Decision guide: webinars, HD and transcripts in Zoom Meeting SDK Client View**

Several settings of Client View, the full-page mode of the Zoom Meeting SDK for Web, depend on the kind of session. The answers below come from the zoom-meeting-sdk-web skill in the partner-built Zoom plugin of Anthropic's knowledge-work-plugins repository.

**Is the session a webinar?** Pass `userEmail` to `ZoomMtg.join()`. The parameter is optional in general but required for webinars, on top of the three values every join needs: `signature` (the JWT from the backend), `meetingNumber` (string or number) and `userName`.

**Should the app attach its own identifier to the join?** Use `customerKey`, and keep it to 36 characters or fewer.

**Which resolution is wanted?** Any HD video depends on SharedArrayBuffer. For 720p, `enableHD` in `ZoomMtg.init()` is already true on version 2.8.0 and later. For 1080p in a webinar, set `enableFullHD`, because its default is false. When developing without COOP/COEP headers, `disableCORP` is the relevant option.

**Are Q&A, polls, chat, captions or breakout rooms needed?** No toggle has to be set. `isSupportQA` (Q&A for webinars), `isSupportPolling`, `isSupportChat`, `isSupportCC` and `isSupportBreakout` each default to true.

**Does the app need transcription messages?** Listen for `onReceiveTranscriptionMsg`. This event has its own condition: "save closed captions" must be enabled.

```javascript
ZoomMtg.inMeetingServiceListener('onReceiveTranscriptionMsg', (data) => {
  console.log('Transcription:', data);
});
```